An app developer for a meal-kit company wants three numbers per review, showing how happy, unhappy and indifferent the customer sounds, so that she can chart them weekly. Claude's tool use on the Claude API can return them as JSON. The Claude Cookbook's JSON extraction recipe (April 3, 2024), written in Python for `claude-haiku-5-5`, defines a `print_sentiment_scores` tool for this job:

```python
tools = [{
    "name": "print_sentiment_scores",
    "description": "Prints the sentiment scores of a given text.",
    "input_schema": {
        "type": "object",
        "properties": {
            "positive_score": {"type": "number", "description": "The positive sentiment score, ranging from 0.0 to 1.0."},
            "negative_score": {"type": "number", "description": "The negative sentiment score, ranging from 0.0 to 1.0."},
            "neutral_score": {"type": "number", "description": "The neutral sentiment score, ranging from 0.0 to 1.0."},
        },
        "required": ["positive_score", "negative_score", "neutral_score"],
    },
}]
```

The `input_schema` is an object with three `number` properties, and all three are required. The 0.0 to 1.0 range is written in words, in each property's `description`.